**Q: Can I reuse token estimates from Claude Sonnet 4.6 when costing Claude Sonnet 5 or 5.5?**

Redo them. Claude Sonnet 5 introduced a tokenizer that yields about 30% more tokens than Sonnet 4.6 for the same text, and Claude Sonnet 5.5 uses that same tokenizer, so one new estimate covers both.

Apply $2 input and $10 output per million tokens (MTok) to either model on the Claude API. Of the two, only Sonnet 5.5 has cache reads at $0.10. Both have 1M context and 128K max output.

Claude Sonnet 5 offers near-Opus quality on coding and agentic work, high-resolution vision (2576px), and effort levels `low`, `medium`, `high`, `xhigh` and `max`.